**The body of a Claude Code skill: keep it concise**

The body of a Claude Code skill is the Markdown that follows the frontmatter in `SKILL.md`, and it should be short. Once the skill loads, its content stays in context across turns, so each line is a recurring token cost. Write what Claude should do, and leave out narration about how or why. The conciseness test you would apply to CLAUDE.md content applies here too.